A volunteer who chairs a neighborhood garden committee runs a monthly Zoom call. The paperwork around it wears her down: an agenda beforehand, notes, a list of who agreed to do what, and a follow-up message afterward.

Each of those chores appears in the Claude marketplace listing for Zoom for Claude. The listing says the connector lets users generate agendas, capture notes, identify action items, and follow up using the transcript, summary, and shared materials of a meeting. After the March call, she can ask in Claude for the action items, then ask for a follow-up built on the transcript, the summary, and whatever materials were shared. When April approaches, she can request an agenda for the next call. The connector is added with the Add to Claude link on its listing.